**Why Claude Code errored instead of changing models**

Claude Code on Google Cloud's Agent Platform (formerly Vertex AI) can move a session to another model after the current one is rejected as unavailable, but sometimes you get a failure. Check whether the model is pinned, whether the session never left the exact Opus or Sonnet version given at launch (through `--model`, for example), or whether your latest `/model` choice was a specific non-default version like Opus 4.8. Failure also follows when every model tried is unavailable, and auto mode narrows switching to models it supports on Agent Platform. These failure cases apply when no fallback model chain is configured.